**Q: My understanding is that a standard WinMain GUI app doesn't need extra work for Zoom Video SDK callbacks on Windows, but my console test tool does. Correct?**

A: Correct. GUI applications using WinMain with a standard message loop already process Windows messages, which the Zoom Video SDK for Windows uses to deliver callbacks. Console applications have no automatic message pump, so they need one added. So do custom main loops and applications that don't use standard WinMain/WndProc. The Zoom plugin's video-sdk/windows skill gives this fix for callbacks that don't fire:

```cpp
while (running) {
    MSG msg;
    while (PeekMessage(&msg, NULL, 0, 0, PM_REMOVE)) {
        TranslateMessage(&msg);
        DispatchMessage(&msg);
    }

    // Your application logic
    Sleep(10);
}
```

The inner loop handles pending messages, and your logic runs afterward, followed by `Sleep(10)`.